To make the `ant` CLI or an Anthropic SDK client authenticate with an `org:admin` access token for Claude Platform's Admin API, setting the token isn't enough by itself. A leftover API key in the same shell would be sent in its place. The token belongs in `ANTHROPIC_AUTH_TOKEN`, and it gets used only once the competing variable, `ANTHROPIC_API_KEY`, has been unset.